An industrial maintenance company runs two agents on Claude Managed Agents (beta), both in a self-hosted environment. One answers repair questions and should consult only manufacturers' manual sites. The other parses sensor logs and has no use for the web. The developer searches the environment settings for a way to enforce this and finds nothing, since `networking` does not apply to self-hosted environments.

The controls are in the agent toolset, where `web_search` and `web_fetch` are configured per tool. For the log parser, the developer sets `enabled: false` on both tools to turn them off. For the repair agent, `allowed_domains` lists the manufacturers' sites; `blocked_domains` is the option when only certain sites should be shut out. These toolset settings work in both environment types, so they hold whether or not the agents stay self-hosted.